**Operational semantics in Inference hooks**

Operational semantics are one of the areas to cover when building an AI security server for Inference hooks (Claude Enterprise organizations only), alongside the request and verdict schemas and signature verification. Runtime behavior has direct consequences for the server. For example, sustained webhook failures attributable to it trip a circuit breaker. The server then stops being contacted, and the organization's **Failure handling** choice applies to every inspected request. If that choice is **Block the request**, users stay blocked until the breaker resets.